**Which endpoint removes Cowork scheduled tasks from a classic project?**

*I've automated most of our Claude Enterprise deletions with the Compliance API: chats, files, project documents, projects. I can't find the call for Cowork scheduled tasks. Does Delete project take them along?*

For a classic project, meaning one that bundles chats and has `is_coordinated` set to `false`, Delete project does not delete its Cowork scheduled tasks. You haven't overlooked a call either, because no Compliance API endpoint deletes those tasks. Removal happens in claude.ai, where the user who owns a task can delete it. In an automated flow, that makes scheduled tasks a manual step to hand to each task's owner.